**Claude labels my support tickets inside XML tags. If a tag is ever absent, how do I keep my Python regex code from crashing on `None`?**

Check the match before reading it, as Anthropic's ticket routing example does with Python's `re` library. With the response text in `summary_and_intent`:

```python
import re

summary_match = re.search(
    r"<summary>(.*?)</summary>", summary_and_intent, re.DOTALL
)
summary = summary_match.group(1).strip() if summary_match else ""

intent_match = re.search(r"<intent>(.*?)</intent>", summary_and_intent, re.DOTALL)
intent = intent_match.group(1).strip() if intent_match else ""
```

Each tagged part gets its own search with the same pattern shape. When the tag is found, `group(1)` is the text between the tags, trimmed by `strip()`. A missing tag yields an empty string for that value.